After switching from a token script to a token file, a platform engineer named Dana finds that her process quits immediately, and the corporate proxy never sees a connection. She changed the command line but left an old environment variable in the deployment.

The Claude Code self-hosted runner (public beta on Team and Enterprise plans) checks its proxy-authorization settings before it contacts the proxy or the control plane. It refuses to start when both `--proxy-authorization-command` and `--proxy-authorization-file` are set, and one flag plus the other flag's environment variable counts as both. Dana removes the leftover variable so that only one source for the `Proxy-Authorization` header remains.

A second combination triggers the same refusal: either flag together with `--nested-model-access`. The fix there is to remove the proxy-authorization flag or turn off `--nested-model-access`. Both flags require Claude Code v2.1.238 or later.